# Questions and answers: defaults in the computer toolset

*These answers cover `computer_toolset_20260801`, the entry in the Claude Messages API `tools` array that declares the computer tool family. The family's individual operations are called members.*

**Which members are on when nothing is configured?**
All of them. Every member of the computer toolset is enabled by default, and that includes zoom.

**Is an empty `configs` different from a missing one?**
No. The following three entries mean the same thing:

```json
{ "type": "computer_toolset_20260801" }
```

```json
{ "type": "computer_toolset_20260801", "configs": null }
```

```json
{ "type": "computer_toolset_20260801", "configs": {} }
```

**Does overriding one member require listing the rest?**
It does not. `configs` is a sparse set of overrides keyed by member name, and defaults apply to any member whose key is absent. The browser toolset (`browser_toolset_20260801`) treats its `configs` the same way, although there the default for `enabled` is set per member.

**How is zoom switched off?**
Set `configs.zoom.enabled` to false. No setting is needed to have zoom on.

```json
{
  "type": "computer_toolset_20260801",
  "configs": { "zoom": { "enabled": false } }
}
```

**Which keys can go under `configs`?**
There are 17. The click members are `left_click`, `right_click`, `middle_click`, `double_click` and `triple_click`. The other pointer members are `left_click_drag`, `left_mouse_down`, `left_mouse_up`, `mouse_move`, `cursor_position` and `scroll`. The keyboard members are `type`, `key` and `hold_key`. The last three are `screenshot`, `zoom` and `wait`.

**Can browser names such as `navigate` be used here?**
`navigate` is a key in the browser toolset's `configs` and is not among the computer toolset's 17 members.